To get into a meeting through the Zoom Meeting SDK on iOS, an app needs three kinds of credentials: the Client ID/Secret of its Meeting SDK app, a backend-generated signature/JWT, and identifiers for the meeting (`meetingNumber`, password). Flows in which a host starts the meeting add a ZAK when needed. These items form the "Confirm Required Credentials" check, the second step of the Meeting SDK iOS 5-Minute Preflight Runbook from the partner-built Zoom plugin for Claude.